**Running the async subagents demo and inspecting its tool calls**

To see what the lead concluded and which tools every agent used, the Claude Cookbook's async subagents recipe (June 2026, Python SDK and asyncio) needs only a short notebook cell. The lead's closing text comes from `answer = await run_spawn_lead()`. The per-agent tally looks like this in the recipe's sample run, where `MODEL = "claude-opus-4-8"`:

```
helper1: 1×sleep, 1×send_message, 1×wait_for_message
lead: 3×wait_for_message, 1×create_subagents, 1×get_status, 1×kill_subagents
```

Lines like these are printed by calling `print_trace()` after the run.